When a client assembles text fragments from a Claude Managed Agents session into the content array of a previewed event, it must decide whether each fragment starts an entry or extends one. A position not seen before calls for inserting the content as that entry, while a position already filled calls for appending to it. In the beta Sessions API, that position is the optional `index` number on each `content_delta`.

```json
{"type": "content_delta", "index": 1, "content": {"type": "text", "text": "Next block"}}
```